Three weeks after a hiring round, an HR coordinator is chasing people one by one to learn who has joined the company's Claude organization and who never answered. Claude Enterprise audit logs already track this through membership events:

- `org_user_invite_sent`: an invite was sent.
- `org_user_invite_re_sent`: an invite was sent again, with `invited_email_address`, `invited_role` and `invite_uuid`.
- `org_user_invite_accepted`: an invite was accepted, with `invited_role`.
- `org_user_invite_rejected`: an invite was rejected, with `invited_role`.
- `org_user_invite_deleted`: an invite was deleted, with `invited_email_address` and `invited_role`.
- `org_user_deleted`: a user was deleted from the organization.

The named values sit in the `event_info` column. The coordinator can ask an Organization Owner or the Primary Owner for an export, which covers the past 180 days, and filter the `event` column for these names.